Diego, a junior developer at a media company, is drafting his first request to relabel an access group in the firm's Claude Enterprise organization. His draft places both the group's identifier and the new label in the JSON payload, and he is unsure what the URL should end with.

For the Claude API's Update RBAC Group endpoint, the identifier belongs in the URL. The path is `/v1/organizations/rbac_groups/{rbac_group_id}`, where `rbac_group_id` is a string path parameter holding the ID of the RBAC Group. For a group whose ID is `rbac_group_012rppKaSVsmTo6NqRDXQXNF`, the request line reads:

```
POST /v1/organizations/rbac_groups/rbac_group_012rppKaSVsmTo6NqRDXQXNF
```

The body then carries only `name`, for example `{"name": "Engineering"}`. Diego should also check that the ID does not point to a group with source type `"scim"`, since groups provisioned by an identity provider cannot be modified via the API. Only Claude Enterprise organizations can use the RBAC Groups API.